Claude Managed Agents (beta) is an Anthropic-hosted surface for stateful agents that are managed on the server. It offers Anthropic-hosted tool execution, persistent agent configs and per-session sandboxes. The Messages API, by comparison, is Anthropic's primary surface, and it serves single requests, streaming chat, tool use, batch processing, prompt caching, structured outputs and custom agent loops. The `claude-api` Agent Skill holds reference material for both.